Players of a pub-trivia app say the questions felt easier after Tuesday. The developer has been appending "-final" and "-final2" to the assistant's name to mark edits, and he can no longer tell which setup was live that week.

Claude Managed Agents (beta) already numbers revisions. An agent is a reusable configuration of model, system prompt, tools, MCP servers and skills, and it carries a `version` field. The creation response shows the starting value:

```json
"version": 1
```

From there, the number increments each time an update changes the agent. A first edit to the system prompt brings it to 2, and a later change of model brings it to 3. The counter is tied to updates that change the agent. By recording `version` in his own logs after each edit, the developer can drop the name suffixes.